**The Permissions tab of a Claude Enterprise custom role**

The Permissions tab sits between the Capabilities and Connectors tabs when an admin opens or creates a custom role under Organization settings > Roles in a Claude Enterprise organization. It lists the seven admin areas that a role can be given access to: Identity & Access, Billing, Analytics, Privacy, User Management, Libraries, and Directory. Each of these areas has its own access level.